During a dispute over notes that a former engineer took to a competitor, a business development lead wants to paste a few lines of Claude's assessment into an email to the other company. That use falls outside the infringement-triage skill in the ip-legal plugin of Anthropic's claude-for-legal repository. Among the things the skill says it does not do is "Quote outputs to counterparties," and the note beside it reads "Privileged if the header applies."

The header in question is the work-product header, which Claude prepends to the triage memo from the `## Outputs` section of the plugin's CLAUDE.md and applies according to role. Privilege is conditional on that header applying. A letter to the competitor belongs to a separate skill, `/ip-legal:cease-desist`, which is gated by the approval chain in the practice profile.